**Which parser to use on slide XML**

Rewritten namespace prefixes corrupt a PowerPoint deck, and the pptx skill in `anthropics/skills` warns that this happens when OOXML is read and written back through `xml.etree.ElementTree`. Its recommended parser for any scripted transform is `defusedxml.minidom`. File format matters before parsing begins. An old `.ppt` has to become a `.pptx` first, through `python scripts/office/soffice.py --headless --convert-to pptx file.ppt`. A template is handled like an ordinary deck when unzipping and zipping, with one condition: the finished file retains its `.potx` extension.